**Don't all GitHub Actions jobs get an OIDC token automatically? A colleague says I have to change my workflow permissions before using Workload Identity Federation with the Claude API.**

Your colleague is right. GitHub hands an identity token only to jobs that explicitly request it, and Workload Identity Federation (WIF) needs that token because it is what the workflow exchanges for a short-lived Anthropic access token. Grant the `id-token: write` permission in the workflow file:

```yaml
permissions:
  id-token: write
  contents: read
```

The permission can go at either the workflow level or the job level. In this block, `id-token: write` is the line that concerns the identity token. Once it is in place, the job still fetches the token in a step and writes it to a file.